`context_management.edits` is where a Claude Messages API request opts in to threshold compaction, the beta feature that summarizes older context at a token trigger. Two things are required: an edit of type `compact_20260112` in that list and the `compact-2026-01-12` beta header. With the Python SDK:

```python
response = client.beta.messages.create(
    betas=["compact-2026-01-12"],
    model="claude-sonnet-5-5",
    max_tokens=16000,
    messages=messages,
    context_management={"edits": [{"type": "compact_20260112"}]},
)
```